**Code execution results in the Claude Messages API**

The Claude Messages API describes the content of a code execution tool result with a union type, meaning a type whose value takes one of several listed shapes. That union is `CodeExecutionToolResultBlockContent`, and it has three members:

1. `CodeExecutionToolResultErrorObject`
2. `CodeExecutionResultBlock`
3. `EncryptedCodeExecutionResultBlock`

A parallel union named `CodeExecutionToolResultBlockParamContent` is its param counterpart. It also has three members, which are `CodeExecutionToolResultErrorParam`, `CodeExecutionResultBlockParam` and `EncryptedCodeExecutionResultBlockParam`. The two result members simply gain the `Param` suffix, whereas the error member changes its ending from `ErrorObject` to `ErrorParam`.

Code execution errors are labelled by a separate type, `CodeExecutionToolResultErrorCode`. It is a closed set of four strings: `"invalid_tool_input"`, `"unavailable"`, `"too_many_requests"` and `"execution_time_exceeded"`. The similarly named `BashCodeExecutionToolResultErrorCode` has those same four values and a fifth, `"output_file_too_large"`, which is not part of `CodeExecutionToolResultErrorCode`.

The API also defines a small object called `CodeExecutionOutputBlock`. It has only two fields, a fixed type label and a file identifier:

```
CodeExecutionOutputBlock
  type: "code_execution_output"
  file_id: string
```

`CodeExecutionOutputBlockParam` has the same two fields, with `type` set to `"code_execution_output"` and `file_id` holding a string. In `CodeExecutionOutputBlock`, the `type` field also has `code_execution_output` as its default.